**Q: Why do I get two answers when I ask how many words a million Claude tokens holds? Shouldn't that be a constant?**

It isn't constant, because it depends on the tokenizer, the component that splits text into tokens. Claude's current tokenizer was introduced with Claude Opus 4.7, and with it 1M tokens covers roughly 555k words, or about 2.5M Unicode characters. Models from before Claude Opus 4.7 fit about 750k words into the same 1M tokens.

The practical effect is that two models can both list a 1M-token context window and still hold different amounts of English prose. A 600k-word collection is under the older estimate but over the current one. A separate rough conversion for smaller sizes puts 200k tokens at about 150k words. All of these figures are approximations.